**Safety Case still `open` a day after responding**

*Q: Wrote the response yesterday. `status.type` is still `open`. No error anywhere. What now?*

Validate your response file and replace it. In Enterprise Frontier Safeguards (beta), Anthropic sends no message when the file that answers a Safety Case (its request to investigate messages) is invalid. Rules to check include:

* On Amazon S3, the path is `review-responses/<case_id>.json`, matching the `case_id` field. Google Cloud Storage adds an `<organization ID>/` folder in front.
* `schema_version`, `case_id`, `submitted_at` and `determination` are present, with no unknown fields.
* `policy_categories` has one to four values for `violation` and none for `no_violation`.
* It is plain JSON of at most 256 kB with no byte order mark, which Windows PowerShell 5.1 adds.
* It uses the bucket's default encryption.

Replacement works until Anthropic reads a valid response.